The Quality Control Checklist for Initiation Reports, used by the initiating-coverage skill in Anthropic's anthropics/financial-services repository, lists the parts of the report with their lengths: Table of Contents (page 2), Investment Thesis & Risks (3-5 pages), Company Overview (6-12 pages), Financial Analysis & Projections (10-15 pages) and Valuation Analysis (8-12 pages). Assumptions run 2,000-3,000 words and document all projection assumptions. Scenario Analysis runs 1,500-2,000 words with Bull/Base/Bear parameters. Appendices include a Data Sources & References page.